Will a batch of prompt-size checks leave less rate limit room for real requests to Claude? No. Measuring prompts draws on one limit and creating messages draws on another, and activity under either one is never charged against the other. A busy period of message creation likewise leaves the measuring limit untouched. Token counting on the Claude API has rate limits that are separate and independent from those of message creation.